**`user.tool_confirmation` or `user.custom_tool_result` for returning data?**

*Two tool-related events in Claude Managed Agents and I keep mixing them up. My code looked up an order status for a custom tool call. Which one hands that back?*

Use `user.custom_tool_result`. That event provides the result of a custom tool call to the session, which is what your order status is. You send it like any other event, with `POST /v1/sessions/{id}/events`, or `client.beta.sessions.events.send` in the Python SDK.

The other event, `user.tool_confirmation`, has a different job: it approves or denies a tool call that paused for approval. A session blocked on either event is idle with `stop_reason: requires_action`.